A mail API's body can carry a `"From"` key without declaring a client's identity, and Claude Code's privacy mod lets that body pass. The mod, which keeps the user's email address from going out as that identity, counts a quoted `"From"` key only when it comes after the word `headers`. This pattern is named `FROM_KEY`. A `From` header given on the command line as `-H "From: ..."` also counts, through the pattern `FROM_FLAG`.